Exploring which schemas and tables exist, and what they contain, is the job of seven tools available to Claude through one marketplace connector. They are `list_schemas`, `list_tables`, `search_tables`, `describe_table`, `describe_tables`, `get_column_values` and `get_relationships`. All seven belong to the CorralData connector, which links Claude to an analytics platform that, by its listing's account, unifies 600+ data sources.